A developer running a recipe-suggestion service on Cloud Run wants it to call the Claude API without a stored key. She lines up identity tokens from several of her Google service accounts, hoping to spot a shared pattern in the subject field that would let her admit all of them at once. She finds only unrelated strings of digits.

No such pattern exists. In Workload Identity Federation (WIF), a workload trades its Google-signed identity token for a short-lived Claude API access token, and a federation rule decides which tokens qualify. In Google tokens, the `sub` claim is the service account's opaque numeric unique ID, and it has no stable prefix. She should look up the whole value for the account and match that in the rule:

```bash
gcloud iam service-accounts describe inference-worker@my-project.iam.gserviceaccount.com --format='value(uniqueId)'
```